**"Headers Present but SAB Still Unavailable"**

"Headers Present but SAB Still Unavailable" is a troubleshooting entry in the Zoom plugin's guide for the Zoom Meeting SDK Web, where SAB stands for SharedArrayBuffer. The guide says that the cause is possibly Chrome older than version 92 or other browser limitations. It lists three fixes: update the browser to the latest version, check incognito browsing (some extensions can interfere), and verify that both the COOP (Cross-Origin-Opener-Policy) and COEP (Cross-Origin-Embedder-Policy) headers are present.